**I'm writing a typed HTTP wrapper for the Claude API's file upload call. Which Anthropic-specific headers does it take, and should I mark them required?**

The Upload File endpoint, `POST /v1/files`, lists two headers: `anthropic-version` and `anthropic-workspace-id`. Each is a string and each is optional, so model them as optional string fields in your wrapper.

For a sense of how they're used, the curl examples for the direct Claude API, Claude Platform on AWS, Google Cloud (Anthropic managed) and Microsoft Foundry all send `anthropic-version: 2026-10-21`. The `anthropic-workspace-id` header shows up only in the AWS example, as `anthropic-workspace-id: $ANTHROPIC_AWS_WORKSPACE_ID`. Separately from these two, each example also sends `Content-Type: multipart/form-data` and an authentication header.